**Telling a sandbox launcher which commit to use**

To pin a session to one revision of a codebase, the launcher of a self-hosted sandbox needs that revision's commit SHA. To hand a session a stored file, it needs a location like an S3 path. Claude Managed Agents (beta) gives both kinds of reference the same home, the session's `metadata` field. Developers who work in Go or C# will find it capitalized as `Metadata`. These values point to the files to be staged, because Anthropic mounts no files or GitHub repositories into self-hosted sandboxes.